Asking for just the ten newest members of a Claude Enterprise organization is simple at the command line: in the `ant` CLI, `--limit` set to 10 caps the total for Admin API member lists, and it works the same way for invites. That expectation does not carry over to groups or roles. For those two lists, the same flag controls how large each page is, not how many results there are overall.